When user-defined tools share a Claude Sonnet 5.6 request with the computer use toolset, `computer_toolset_20260801`, fine-grained tool streaming is switched on tool by tool and not for the whole request. The old beta header, `fine-grained-tool-streaming-2025-05-14`, causes a 400 error alongside the toolset, so delete it. Then add this field to the definition of each user-defined tool that needs the behavior:

```json
{ "eager_input_streaming": true }
```